**Q: A colleague told me to put the written instruction ahead of the screenshot when I build a computer use message for Claude. Is that real advice, or does the order not matter?**

Your colleague is right. In "Best practices for computer and browser use with Claude" (May 13, 2026, written for the Claude 4.6 family and Opus 4.7), Anthropic recommends putting the text block first in the messages content array and the image block second:

```python
content = [
    {"type": "text", "text": "Click on the Submit button"},
    {"type": "image", "source": {"type": "base64", "media_type": "image/png", "data": screenshot_b64}},
]
```

Anthropic's reason is that the model then knows what it is looking for while it processes the screenshot, which improves click accuracy. The guide marks the reverse order, image first and text second, as not recommended.